**Q: Are there Java-specific things I should deliberately let slide when reviewing PRs to the Anthropic SDK for Java?**

There are three, listed under "This repository's own rules" in the REVIEW.md of anthropics/anthropic-sdk-java as things not to report. The first is a test that uses `@Isolated` where the Tests section of the repository's `CLAUDE.md` asks for a `@ResourceLock`. A violation of `CLAUDE.md` is otherwise reported as Important, but this one is not reported. The second is a warning on `System.err` that does not check the log level. The third is a helper that uses the default `jsonMapper()` and not the client's `jsonMapper` option. A reviewer who meets any of these leaves it out of the review.